**`No such file or directory` for `synthetic.conf` is not a blocker**

Seeing that message, or empty output, while setting up a macOS host for Claude Managed Agents self-hosted memory stores (beta) means you can proceed. The command that appends the `mnt` line makes the file if it doesn't exist. One result calls for a small fix beforehand: a last line that has no trailing `$` is unterminated, and `echo | sudo tee -a /etc/synthetic.conf` ends it. All of these results come from this inspection command, which prints line ends as `$`:

```bash
cat -et /etc/synthetic.conf
```